**Q: My bigger Claude tier failed the eval at low effort and then passed one notch up. Is the smaller tier still worth any runs? And is there ever a reason to go up a tier?**

Yes to both, under narrow conditions. After a fail-then-pass on tier k, you may still probe tier k-1 cells whose projected cost is under c*, the cost of the incumbent (your current passing cell). These are overlap probes: the smaller model working hard against the smarter model barely trying. They are the only place the model × effort cost walk branches.

Upward movement happens once, through the extension trigger. If the top row's low-effort cell failed and that row's passing cells price near the tier held above the grid, you probe that tier's low-effort cell before stopping.